Students using a chemistry homework helper on Claude Haiku 5.5 shouldn't get the answer-checking tool until they submit an attempt. The developer wants it declared from the first request, so `tools` never changes, yet kept out of the model's view until then.

The `defer_loading` flag, used with mid-conversation tool changes (beta header `inline-tools-2026-09-15` or `mid-conversation-tool-changes-2026-07-01`), does this. It is set alongside `name`, `description` and `input_schema`, as in this Python declaration:

```python
tools = [
    {"name": "check_answer", "description": "Check a submitted answer",
     "input_schema": {"type": "object", "properties": {"answer": {"type": "string"}}},
     "defer_loading": True},
]
```

A deferred tool is known to the request but is not loaded into the model's context until a `tool_addition` block surfaces it. After the student submits, the app appends to `messages[]`:

```python
{"role": "system", "content": [
    {"type": "tool_addition", "tool": {"type": "tool_reference", "name": "check_answer"}},
]}
```

Because `tools` stays unedited, the cached prefix is kept.